**I always figured transcripts vanish once a dream has digested them, so effectively nothing is retained. Correct?**

That's mistaken. Sessions in Claude Managed Agents are stateful resources, and their transcripts persist until you delete them. A dream, the research-preview job that mines past sessions to rebuild a memory store, never deletes or modifies its inputs. The session that runs the dream's own pipeline is archived rather than deleted at the end, so its transcript stays available too. Dreams are not eligible for zero data retention (ZDR). The one exception is self-hosted Managed Agents under Legacy ZDR. If you do delete transcripts, mind the timing: deleting an input session while its dream is `pending` or `running` makes the dream fail with `input_session_unavailable`.